**Q: We turned off human review with Enterprise Data Controls and kept Anthropic-managed storage. Will Managed Agents sessions still run?**

No, because that workspace doesn't use Enterprise Frontier Safeguards (EFS). Once Anthropic Human Review (Anthropic's review of automated safety monitoring findings) is off, Claude Managed Agents runs sessions only when all three conditions hold:

1. You use Claude Platform directly, not through a cloud provider.
2. The workspace uses EFS for your own organization, not to offer EFS to your customers.
3. No user profile is attached to the workspace.

Turning the review off with Enterprise Data Controls (beta) alone leaves the second condition unmet. To avoid these limits, run your sessions in a workspace that has Anthropic Human Review on.